**Q: Can't I just multiply my old token counts by 1.3 to plan for Claude Fable 5?**

That gives a ballpark at best. Claude Fable 5 launched on June 9, 2026 with the tokenizer introduced with Claude Opus 4.7, which yields roughly 30% more tokens for the same text than models before Claude Opus 4.7. The real increase varies with content and workload shape, so a flat multiplier can miss in either direction.

The method given at launch was to measure: send your actual prompts to the token counting API and name the model in the request.

```
model: "claude-fable-5"
```

The result is the token count for that prompt under the tokenizer Claude Fable 5 uses.